In the Claude SDKs, the tool runner (beta) is the component that performs the agentic loop for you. One pass through the loop has four steps: the runner calls the Claude API, detects any tool use requests in the response, executes the matching tool functions that you supplied, and feeds their results back to Claude. It then starts another pass. The loop ends when Claude stops calling tools, and the last message that the runner yields is the final response.